**In a Bun-based Claude Code channel that streams replies over SSE, what listener settings should I use so quiet streams stay open?**

Set `idleTimeout: 0`. The two-way example channel (an MCP server that feeds events into a Claude Code session, written in TypeScript) starts its HTTP listener this way:

```ts
Bun.serve({
  port: 8788,
  hostname: '127.0.0.1',
  idleTimeout: 0,  // don't close idle SSE streams
  async fetch(req) {
    // request handling
  },
})
```

With `idleTimeout: 0`, a Server-Sent Events stream on `GET /events` isn't closed while it sits idle between Claude's replies. The port is 8788. Binding to `127.0.0.1` keeps other machines out, but a web page in a browser on the same machine can still reach the port, so begin the handler with `Host` and `Origin` checks. Channels are a research preview; Team and Enterprise organizations must enable them explicitly.